**How the speed-to-lead skill structures a first reply**

Anthropic's Small Business plugin, kept in the anthropics/knowledge-work-plugins GitHub repository, includes a skill called speed-to-lead that handles inbound sales inquiries. One of its reference files, `response_patterns.md`, lays out how a reply should be built for each bucket, meaning each category an inbound lead can be sorted into: Qualified, Hot, Unclear and Out of scope. The same file defines a digest format for scheduled runs.

One rule is shared by all four buckets: answer the actual question first. The file's reasoning is that everything else in a reply is secondary to proving that a real person read what the prospect wrote.

The Qualified reply is the standard form. It stays under 100 words and follows this template:

```
<Greeting per voice profile>

<Answer their specific question.>

<Confirm you can help, in one line.>

<Two or three real calendar slots.>

<Sign-off per voice profile>
```

The greeting and sign-off follow the owner's voice profile. Between them, the answer to the prospect's specific question comes before the one-line confirmation and before any offer of a meeting.

Two features of this template are rules for every reply the skill writes, and each comes with a stated reason. The 100-word ceiling exists because prospects are contacting competitors in the same sitting. The demand for real times means Claude has to read the calendar before proposing anything, since an offered slot that turns out to be taken costs a second exchange at the exact moment speed mattered.